# What Claude for Financial Services Adds to Financial Modeling

Claude can reach financial data tools through connectors, which are links that give Claude access to outside platforms such as S&P Global, Daloopa, and Box. With those links in place, a user who is evaluating a deal connects Claude to the relevant data platforms, points it to the deal, and receives working spreadsheets for financial analyses. The user then reviews the assumptions and edits the model in Excel with its formulas intact.

Claude for Financial Services is an offering that builds on this ability to connect to financial data tools and adds expanded services. It has three components.

**Financial data connections.** The offering includes connections to financial data.

**Specialized Skills.** Users receive Skills designed for institutional-grade analysis and frameworks. Skills for financial analysis and Skills for valuation are two examples.

**Expert implementation support.** This support reaches customers in three forms: tailored onboarding, training, and best practices.

A private equity team reviewing a healthcare SaaS company shows how the parts relate. Data connections supply the company's historical financials and the trading multiples of comparable public companies. From those inputs and the deal parameters, Claude produces an Excel model. A team that also wants specialized valuation Skills, or wants experts to guide onboarding and train its staff, finds those additions in Claude for Financial Services.